**Can I hand Claude Fable 5.1 a pile of screenshots and have it draw me a revised mockup? And is the reply allowed to be as long as its 1M limit?**

The screenshots are fine, because Claude Fable 5.1 takes text and images as input. Its output is text only, so it can describe the revised design in writing but will not return an image.

The 1M figure is not the reply limit. It is the context window, which is 1M tokens on Claude Fable 5.1. Output has a separate ceiling of 128K tokens, which is the limit on the synchronous Messages API. Size your prompts against the 1M window and your expected responses against 128K.